A senior reviewer has set aside an afternoon to check a background write-up on a newly covered company, and he wants a list to check it against. The write-up came from Task 1 of the initiating-coverage skill in Anthropic's financial-services repository, which specifies its contents closely.

Task 1 produces a Company Research Document of 6,000-8,000 words. It covers the company overview and history, management bios of 300-400 words each for 3-4 executives, products and services analysis, and an industry overview. It also includes competitive analysis of 5-10 competitors, TAM sizing (an estimate of the total addressable market), and a risk assessment of 8-12 risks across 4 categories.

The skill tells Claude to write the full length rather than summaries and to skip no required section. If the reviewer counts only two bios or four competitors, the document falls short of the specification.